**Our nightly batch job isn't a "Messages request," so can we skip auditing it?**

We're moving to Claude API version `2026-10-21`. I only planned to review our live chat calls. The overnight Message Batch and the token-count pre-check seem like separate things.

**Answer:** Review all three. The Messages API breaking changes in `2026-10-21` cover requests to `POST /v1/messages`, token counting, and every individual request inside a Message Batch created with `2026-10-21`. Those changes are 400 errors for `document` blocks placed directly in `assistant` messages, for non-empty `citations` on `text` blocks in `user` messages, and for sending `temperature`, `top_p`, or `top_k`. Check the code that builds your batch entries and your token-count payloads against the same list that you use for the chat calls.